Concert listings scraped from venue pages sometimes lack a support act, so an events app marks that field as allowed to be empty, reusing a definition copied from another tool. The developer also asks for quicker responses. Claude Sonnet 5.6 returns a 400.

Either change can be responsible. On Claude Opus 5.6 and Claude Sonnet 5.6, a schema used for structured outputs or for a strict tool must contain only keywords that are part of JSON Schema. The copied definition includes `nullable`, which is not one of them, so the request is rejected. The developer removes `nullable` and checks the rest of the schema for other keywords from outside JSON Schema.

The speed request is the second suspect. Sending `speed: "fast"` to these two models is a 400 unless the Fast Mode page lists it for the platform in use. Where it is not listed, the parameter has to go.